The Description-Discernment loop pairs two of the four competencies of the 4D Framework (Delegation, Description, Discernment, Diligence). In the Claude Academy course "AI Fluency for small businesses," learners apply it to real research. They practice crafting effective, context-rich prompts, and they critically evaluate the research that AI produces before acting on it.